Aiko has personal reminders in her Claude Code user settings, her repository adds a few more, and her company has just deployed its own set. She expects one list to wipe out the others.

With `spinnerTipsOverride`, the setting for custom tips in the spinner line, the tips accumulate: when several settings files set the key, Claude Code shows tips from all of them. Her reminders, the repository's plain string tips, and the company's tips share the rotation.

The other three fields do not accumulate. Claude Code takes `tipsFile`, `label`, and `excludeDefault` separately, each from the highest-precedence source that sets it among managed settings, the `--settings` flag, and user settings. If only the company sets `label` and only Aiko sets `tipsFile`, both values are used. `tipsFile` and `label` require Claude Code v2.1.247 or later.